Narrative text and a table of lung-function results appear together in one made-up COPD consult. The pulmonary function test (PFT) table gives readings before and after a bronchodilator alongside percent predicted, and it sits between the earlier parts (reason for consult, HPI, PMH, medications) and the later ones (interpretation and assessment/plan). That layout belongs to `sample-note.md`, the synthetic pulmonary consult bundled with the clinical-note-extract skill in Anthropic's anthropics/healthcare repository on GitHub.